**Q: If we move Claude Code to a self-hosted environment, I assume our developers lose the ability to start sessions from their phones or the browser. Right?**

No, the ways of starting a session stay the same. A self-hosted environment is one where Claude Code sessions run on infrastructure your organization owns, and those sessions are still started from the web, mobile, desktop, or a routine. What changes is where the session runs: inside your network, near your internal services, toolchains and security controls, instead of on Anthropic's infrastructure. A developer can therefore still launch a session from mobile while it runs on your compute. Anthropic described this behavior when it announced the public beta on Aug 6, 2026.